Anyone wondering which usage limits govern slide work done with Claude inside PowerPoint can look at their existing Claude account. The limits on that account are the ones that apply, because use of the add-in is tied to it. This holds for Claude for PowerPoint, the add-in offered on Pro, Max, Team, and Enterprise plans, when it is used with a Claude account.